# Worked example: changing a Claude Tag Bundle's GitHub access

In the Claude Tag beta organization API, a Bundle keeps two lists of GitHub repositories, one that gives Claude write access and one that gives read-only access. Suppose an administrator wants to reduce one repository from write access to read-only.

She starts with Get Bundle Repositories:

```
GET /v1/organizations/claude_tag/bundles/{bundle_id}/repositories
```

The response identifies repositories by their current names. It leaves out access to a personal account's repositories, along with any access that Claude's GitHub App cannot use now, so the Bundle may hold access that she does not see.

Her change goes to Update Bundle Repositories:

```
POST /v1/organizations/claude_tag/bundles/{bundle_id}/repositories
```

Because the repository is moving from one list to the other, she sends both lists: the write list without it and the read-only list with it. Each list that she sends replaces the stored one, so she includes every entry she means to keep. The repository is new to the read-only list, and an entry that a list does not already hold must be available to the organization. In a different request, omitting a list would leave it unchanged, and null or an empty list would clear it.

The access hidden from her read stays as it is after the update. One case differs: had she added an `owner/*` entry, the update would have removed access to a repository that Claude's GitHub App no longer reaches in that GitHub organization.

If a colleague updates the same Bundle's repositories after she does, the colleague's update wins, since the later of two updates prevails. Her request would return 400 if the Bundle were one of those managed in claude.ai.